**Q: I assumed approving a plan in Claude Code just marks it as OK and I'm still in plan mode until I switch out myself. Right?**

That's not how it works. Approving a plan in Claude Code takes the session out of plan mode, and Claude begins editing. The session switches to whichever permission mode the approve option you picked describes. A permission mode determines which actions Claude can take without asking you first.

For example, choosing **Yes, and use auto mode** starts the work in auto mode, where a classifier model reviews actions instead of you. Choosing **Yes, manually approve edits** has you review each edit individually. If you aren't ready for Claude to start changing files, choose **No, keep planning**, which keeps the session in plan mode while you describe what should change.